Counsel handling a dispute need one full reference timeline to work from, with every event tagged and annotated. Unless a statement-of-facts or witness-specific variant is requested, that is the document `/chronology` produces. It is saved in the matter's folder as `~/.claude/plugins/config/claude-for-legal/litigation-legal/matters/[slug]/chronology.md`, with `[slug]` standing for the matter's identifier. This default format is called the working chronology, and the skill that builds it is part of the litigation-legal plugin in Anthropic's claude-for-legal GitHub repository.